A user of the corporate-legal plugin from Anthropic's claude-for-legal repository who asks to drop `[verify]` tags on cited authorities should first hear what the trade-off is. The same holds for removing the `[review]` flag or the source attribution tags on retrieved documents. Claude is instructed to give that explanation before any removal because all three are regarded as load-bearing guardrails by the `/corporate-legal:customize` skill.